A care coordinator at a home-health agency wants to keep her ongoing work on one patient group together in Claude instead of scattering it across unrelated conversations. The agency has a HIPAA-ready Claude Enterprise organization, and she sees more than one place in Claude's products that offers something of the kind.

The covered choice is Projects in chat. In Claude Enterprise, Projects are an Eligible Service, which means they fall under Anthropic's Business Associate Agreement (BAA), for versions of the BAA accepted after 12/2/25. That coverage applies to projects in chat only.

Projects in other products are not covered, even when they are accessible in her organization, so seeing the option does not indicate coverage. She should set up the project in chat, after confirming that the Primary Owner activated HIPAA compliance and accepted the BAA after 12/2/25.